**I've heard that Claude Desktop verifies a marketplace repo is private before auto-installing from it. Does that protect our GitHub Enterprise server too?**

No. Claude Desktop on 3P runs that check only on the code hosts that it lists as public, such as `github.com` and `gitlab.com`. There, every fetch of an unpinned plugin marketplace repository with a credential confirms that the repository is private before any plugin installs automatically. The Anthropic marketplaces that need no pin are exempt from the check.

Your own GitHub Enterprise or GitLab server, like any other unlisted host, isn't checked. Plugins from it install and update even when anyone can read the repository. To hold devices on a version you approved, pin the entry with a full commit SHA in `ref`.